**Limiting data loss when a storage bucket fails**

Sealed Safety Data that never reaches your customer-owned storage bucket might be lost, so a failing bucket on the Claude API needs an immediate report to your Anthropic account team. One report covers each failure. After reporting, repair the bucket and fetch it again roughly a day after its last daily check, shown in `status.last_checked_at`. Keep repairing and rechecking while it still fails. The trigger for this routine is `status.healthy` reading `false` in the response to `GET /v1/organizations/external_storage/{external_storage_id}`, which requires `anthropic-beta: efs-2026-10-01`.